**`ANTHROPIC_GOOGLE_CLOUD_WORKSPACE_ID` in Claude Code**

`ANTHROPIC_GOOGLE_CLOUD_WORKSPACE_ID` holds the workspace ID for Claude Models on Google Cloud (Anthropic managed). Claude Code requires it, with one exception that has two conditions: the Claude Code version is v2.1.307 or later, and `ANTHROPIC_GOOGLE_CLOUD_BASE_URL`, the endpoint URL override, is set. Meeting only one of those conditions leaves the variable required. The ID in the example is a placeholder.

```bash
export ANTHROPIC_GOOGLE_CLOUD_WORKSPACE_ID="your-workspace-id"
```